Too few peaks from an nf-core ATAC-seq run can be addressed by adjusting the threshold with `--macs_qvalue 0.1` or by switching to broad peaks with `--narrow_peak false`. A different symptom, a low FRiP score, is a possible sign of over-transposition, and `plotFingerprint/` is where library complexity can be examined. These ATAC-seq fixes are set out in the nextflow-development skill's troubleshooting reference, which Anthropic includes in its bio-research plugin.